At a farm-equipment rental firm, two internal services reach Claude through Amazon Bedrock. One is set up for the `bedrock-mantle` endpoint, and the other calls the `InvokeModel` API on the `bedrock-runtime` endpoint. The developer moving both to the Anthropic Python SDK assumed that a single Bedrock class would be the choice for both.

The SDK has two Bedrock clients, and the endpoint decides which one to use. `AnthropicBedrockMantle` goes with `bedrock-mantle`. `AnthropicBedrock` goes with `InvokeModel` on `bedrock-runtime`. Both classes live in the base `anthropic` package and need the same extra dependencies, so one install command serves the two services:

```bash
pip install "anthropic[bedrock]"
```

```python
# service on the bedrock-mantle endpoint
from anthropic import AnthropicBedrockMantle

# service using InvokeModel on the bedrock-runtime endpoint
from anthropic import AnthropicBedrock
```